**Q: Saily MCP server auth is OAuth, correct? Which version?**

Correct. For authentication, the Saily MCP server supports OAuth 2.1 with PKCE. OAuth is an authorization standard, and PKCE (Proof Key for Code Exchange) is an extension that protects its authorization code flow. The server is the MCP (Model Context Protocol) plugin for Saily, an eSIM store with travel data plans for 190+ countries, listed in the Claude marketplace. OAuth 2.1 with PKCE covers authentication only. For payment, Saily's listing names other mechanisms: Shared Payment Tokens (SPT) via Stripe's agentic commerce infrastructure, and the Machine Payment Protocol (MPP) for direct REST-based purchases.